The canva-creator skill, part of Anthropic's small-business plugin in the knowledge-work-plugins repository, tells Claude not to treat a successful Canva autofill job (an API request that fills a template with content) as proof that the design is right. This check is not enough:

```
Job status: success ✓
result.design.id: present ✓
→ Present to owner
```

Such a job can still render stock landscape graphics. The skill has Claude export each design to a permanent PNG through `POST /exports` or the `export-design` MCP tool, look at it, and present it to the business owner only after confirming that it contains real assets.